Nadia builds a booking site for music teachers, and its pages are rendered on the server first. Reading Zoom's React example, she has two questions: what tidies up when a student closes the tab, and is the setup code at the top of the file safe for her?

The zoom-meeting-sdk-web skill, from the partner-built Zoom plugin in anthropics/knowledge-work-plugins, addresses both for the Zoom Meeting SDK for Web. Zoom's official React sample uses no React lifecycle hooks such as `useEffect`. The SDK's `leaveOnPageUnload` option handles cleanup instead, and the sample sets `leaveOnPageUnload: true` at init.

On her second question, the sample runs these lines outside the component:

```tsx
ZoomMtg.preLoadWasm();
ZoomMtg.prepareWebSDK();
```

The skill flags `preLoadWasm()` at top level as a module-scope side effect that may cause issues with server-side rendering (SSR), which is how Nadia's site works.